Much better results from Claude, right from the start, come from how a prompt begins. The first line should carry an action verb and define the task explicitly, as "Write three paragraphs about how solar panels work" does with its verb, its topic, and its length. Claude Academy's course on Claude with Google Cloud's Vertex AI calls this prompting technique being clear and direct.